Controlling how deeply Claude thinks is done with effort on Claude 4.6 and later models. That control goes along with a change of thinking mode. If your Claude API application comes from an earlier model generation and uses extended thinking, updating its thinking configuration is part of the migration. The mode that takes the place of extended thinking on these models is adaptive thinking.